Priya runs her web app's integration tests inside a sandbox on her Windows laptop. Her Postgres database and her development server are both running on the same machine, yet every test that tries to connect to them fails.

This is the default in Anthropic Sandbox Runtime (srt), whose Windows support is alpha. A sandboxed command cannot connect to anything on `localhost` except the sandbox's own proxies. A development server is out of reach, a database is out of reach, and so is a server that a different sandboxed command started. Launching the database from inside the sandbox in a separate command would therefore not help her.

The setting that changes this is `network.allowLocalBinding`, which is off by default. On Windows it also requires installing srt with the `--allow-loopback` flag.